KoalaFix has a rule for the case where two people save different values in a team's shared memory. The one with more standing wins. If their standing is tied, KoalaFix opens a dispute, and a person settles it. KoalaFix is a connector in the Claude marketplace that gives software teams one memory across the AI tools they use, and its `settle` tool can resolve a disagreement.